`tool_choice` affects whether Claude Haiku 5.5 thinks before calling a tool in the Messages API. Setting it to `any` or to a named tool forces a tool call, in which case thinking is skipped and the tool call comes first in the response. With `tool_choice: {"type": "auto"}`, Claude Haiku 5.5 is able to think first, and the prompt should then state when the tool is to be used.